Half the downloads in a museum's archive mirror keep failing. The developer's script copies everything attached to the curators' claude.ai projects, and it sends every attachment ID to one download routine, as though all entries were alike.

They aren't. The Claude Compliance API, whose project endpoints serve Claude Enterprise organizations only, gives each project attachment one of two shapes and labels it in the entry's `type` field. A `project_file` is an upload, read with the Download file content endpoint. A `project_doc` is plain text, read with the Get project document content endpoint. Any code that walks the list has to branch, as in this Python sketch, where both helpers are the developer's own wrappers:

```python
for entry in response["data"]:
    if entry["type"] == "project_file":
        download_file_content(entry["id"])
    elif entry["type"] == "project_doc":
        get_project_document_content(entry["id"])
```

Both calls need a Compliance Access Key, created in claude.ai, that has `read:compliance_user_data`.